**Project rules versus task instructions for Claude in GitLab**

Guidance for Claude Code in a GitLab pipeline falls into two kinds. Some of it describes the project as a whole, such as standards and conventions. Some of it describes the single task that a job performs, such as reviewing a merge request. The beta GitLab CI/CD integration has a primary mechanism for each kind. Task-specific instructions go into a custom prompt passed via the `-p` flag in the job, while project-level rules go into a `CLAUDE.md` file.